Once an agent has produced a report in a Claude Managed Agents session, the developer can list the session outputs and download them. Material going the other way is handled by uploading files, with mount paths and session resources as part of the same files feature. If the material is a set of repositories, several can be mounted and the token can be rotated; the resource for that is `github_repository`.